**How do I unlink Shop Pay from Claude Duet?**

Disconnect it from inside Claude Duet, the same place where it gets connected:

1. In Claude Duet, select your Claude Duet avatar.
2. Select payments, then choose Shop Pay.
3. Select "Disconnect".

Shop Pay, Shopify's wallet, is built into Claude Duet and isn't listed in the connectors directory, so there's no entry for it to look for there. It's also separate from the Shopify connector that lets Claude work in your Shopify store, and you can use that connector without Shop Pay. Claude Duet is a research preview for Pro and Max plans in the US.